A webhook channel for Claude Code is an MCP server that listens on a local HTTP port. External systems such as CI or monitoring tools POST to that port, and the server pushes the payload to Claude in the Claude Code session. Channels are in research preview, and Team and Enterprise organizations must explicitly enable them.